An evaluator scoring Claude Opus 5.6 on math problems might want to inspect how it reasoned as well as the final answer. Through the OpenAI SDK compatibility layer for the Claude API this is not possible: thinking is on by default for that model, yet the response does not include it. Seeing the reasoning means moving the call off the compatibility layer and onto the native Claude API, which can return summarized thinking.